**My MCP tunnel's server cert expires soon and I can't find a renewal CronJob. I installed via Helm without programmatic access. Do I rebuild the CA?**

Keep your CA. The Anthropic Helm chart for Claude Platform MCP tunnels (research preview) creates no renewal CronJob in this mode, so you sign the new server certificate yourself with the CA you already have. Work inside the `mcp-tunnel/` directory saved from installation:

```bash
export TUNNEL_DOMAIN=YOUR_TUNNEL_DOMAIN_HERE
openssl req -new -key data/tls.key -out /tmp/server.csr \
  -subj "/CN=${TUNNEL_DOMAIN}"
openssl x509 -req -in /tmp/server.csr \
  -CA data/ca.crt -CAkey data/ca.key -CAcreateserial \
  -out data/tls.crt -days 90 -extfile data/tls.ext

kubectl -n mcp-tunnel create secret generic mcp-tunnel-cert \
  --from-file=tls.crt=data/tls.crt --from-file=tls.key=data/tls.key \
  --dry-run=client -o yaml | kubectl apply -f -
```

The final command refreshes the `mcp-tunnel-cert` Secret, and the proxy hot-reloads the certificate from its mount.